The abuse-protection reference of the `build-mcp-app` skill, part of Anthropic's `mcp-server-dev` plugin, opens with the exposure of an authless StreamableHTTP MCP server, one that requires no token: it "is reachable by anything on the internet." The reference then lists three resources that the operator has to protect. The first is the server's own compute. The second is any upstream API quota that its tools consume. The third is egress bandwidth, the outbound traffic used by large `callServerTool` payloads.